**Fields of the report-builder report spec**

The report spec format used by the report-builder skill in Anthropic's Small Business plugin has eight fields: Report name, Cadence, Period, Comparison, Grouping, Metrics, Sources and Notes. Report name is short and recognizable to the owner, Period is the window each run covers, and Notes holds anything the owner clarified.

```
Report name:  <short, owner-recognizable>
Cadence:      one-off | weekly | monthly | quarterly
Period:       <the window each run covers>
Comparison:   <prior period | same period last year | target | none>
Grouping:     <dimension, or none>

Metrics:
  <name>  =  <formula>  [source]
  <name>  =  <formula>  [source]

Sources:      <connectors used, or "uploaded file">
Notes:        <anything the owner clarified>
```